Omar has pasted the same timing code into a dozen methods of his desktop driver to find out which action is slow. He would prefer one place that wraps them all.

The beta computer toolset (`computer_toolset_20260801`) in the Anthropic Python SDK provides that hook. Overriding `execute(context, name, input)` and calling `super().execute(...)` runs code around every call:

```py
import time
from anthropic.tools.computer import BetaAbstractComputerToolset20260801

class MyDesktop(BetaAbstractComputerToolset20260801):
    def execute(self, context, name, input):
        start = time.time()
        result = super().execute(context, name, input)
        print(name, time.time() - start)
        return result
```

A driver that skips `super()` can instead forward every call to a remote desktop. Two cautions apply. `execute` runs after `confirm`, the approval callback, so nothing checks an input that Omar changes there. The override also marks every tool as served, so he has to turn off the unsupported ones with the `configs` option.